Code review at an airline's internal-tools team turns up a helper that prints "removed" whenever a request comes back with any JSON at all. The helper sends deletes for claude.ai chats, files and projects in a Claude Enterprise organization.

A better test is available in the response. Each successful delete in the Claude Compliance API returns a small confirmation envelope with an `id` and a `type` discriminator, a string naming what happened. Delete chat responds like this:

```json
{
  "id": "claude_chat_01H5CWunD7RpVJ5bHa8RCkja",
  "type": "claude_chat_deleted"
}
```

The helper should inspect `type` before it treats the delete as confirmed. Because it serves several endpoints, it can't hard-code one string: `claude_chat_deleted` belongs to Delete chat alone. The exact values for Delete file, Delete project document and Delete project are given in each endpoint's response schema in the API reference.